**Rejection in a Linked billing app review is final inside the Console**

A rejection in Anthropic's review of a Linked billing app (Claude Platform OAuth, beta) sets the app's status to **Not approved**, and nothing in the Claude Console undoes it. The developer can't publish the app a second time. Editing the app is still possible, but saving an edit doesn't open a fresh review. Another review has to be requested from Anthropic support. Apps of organizations with invoiced billing aren't reviewed at all, so this outcome concerns apps that go through review.